A platform engineer named Hiro sends a welcome guide to every new administrator of his company's parent organization. His script also sent it to a long-serving administrator whose role had only been changed.

The script watches `parent_organization_member_updated` activities in the Claude Compliance API feed (`GET /v1/compliance/activities`). This type records that a parent-organization admin role was granted or changed for a user, so it covers both cases. The `action` field separates them: `added` means the user was newly granted the role, `role_changed` means an existing role changed, and `unspecified` is the third possible value. The `role` field is the role that the user now holds on the parent organization.

Hiro's Python fix calls his own mailer only for new grants:

```python
if activity["action"] == "added":
    send_welcome(activity["user_id"], activity["role"])
```

Role removals are recorded under a separate type, `parent_organization_member_removed`.